Will a real, identifiable group of people value a solution enough to use it, come back to it, pay for it, and/or tell others about it? Collecting evidence on that question, rather than on the problem space, is what a startup does while it makes its minimum viable product (MVP). This is the view of Anthropic's guide "The Founder's Playbook: Building an AI-Native Startup," which notes that many founders see the MVP stage as construction and argues that it is "still fundamentally an evidence-gathering exercise."